`allowed_inference_geos` and `default_inference_geo` are optional, nullable string fields on the `platform_workspace_created` activity in the Claude Compliance API. The first lists the inference geos that the workspace allows as one comma-separated string, or holds "unrestricted" when every geo is allowed. The second is the inference geo applied when a request does not specify one.

```json
{
  "type": "platform_workspace_created",
  "workspace_id": "wrkspc_01HX...",
  "allowed_inference_geos": "global,us"
}
```